To move virtual machines to AWS, a user can tell Claude "move VMware to EC2"; for a database migration, "convert SQL Server to Aurora". Turning COBOL into Java starts with "modernize my mainframe COBOL", a guided .NET modernization with "migrate .NET Framework to .NET 8", and a version upgrade with "upgrade Java to version 21". These are example prompts from the listing for AWS Transform, a plugin operated by asking Claude for a migration or analysis task.